**An Admin API key cannot list federation rules**

If the only credential you hold is an Admin API key, you cannot use it to read your organization's federation rules through the Claude API. That job takes an OAuth access token scoped to `org:admin`, which comes either from a workload identity federation rule or from running `ant auth login --scope org:admin`. The operation with this requirement is List Federation Rules, a beta organization endpoint reached at `GET /v1/organizations/federation_rules`.